The Brand Voice Documentation Framework is a reference inside the `brand-review` skill of Anthropic's Marketing plugin. It serves to evaluate content against brand standards or to help a user document a brand voice. It says that a complete brand voice document should cover seven areas: Brand Personality (the brand defined as if it were a person), Voice Attributes, Audience Awareness, Core Messaging Pillars, Tone Spectrum, Style Rules (specific grammar, formatting and language rules) and Terminology (preferred and avoided terms).